**Q: What goes in the Authorization header when I create a vault credential through Google Cloud? I assumed it was my `ANTHROPIC_API_KEY`.**

That variable belongs to the Claude API example at `api.anthropic.com`. The Google Cloud (Anthropic managed) example for creating a Managed Agents vault credential, which is in beta, sends a Google access token from application default credentials. The `gcloud` command prints the token, and the shell inserts it into the header:

```bash
-H "Authorization: Bearer $(gcloud auth application-default print-access-token)" \
```

This header authenticates your own request to `claude.googleapis.com`. It is unrelated to the `token` field inside the JSON body's `auth` object, which is the MCP server secret that a `static_bearer` credential stores in the vault.